Sending trace context to the Claude API while keeping baggage out of the request is a matter of which OpenTelemetry propagator your application registers. The Anthropic SDK uses your application's propagator for each request, so if it writes baggage, your baggage entries go to the API along with the context. Register only the W3C trace context propagator to avoid that. The same propagator is the remedy for requests that are missing the header named `traceparent`.